**Question:** I upgraded Claude Code and now I get a warning at startup about my `Bash(git * main)` permission rule. What's wrong with it?

**Answer:** Claude Code 2.1.246 added a startup warning for Bash allow rules that place a wildcard before the subcommand. Your rule has that shape:

```
Bash(git * main)
```

The `*` sits where the subcommand would go, so the rule also matches options inserted before the subcommand. That makes it match more than just the subcommand position suggests, and the warning points this out.

Version 2.1.246 made one more permissions change: `/permissions` gained an Auto mode tab, where you can view and edit the auto mode classifier rules.